**Scoping a federation rule to, say, three workspaces with Terraform**

Begin with one workspace on the rule itself, then add the other two with a pair of `anthropic_federation_rule_workspace` resources, since each enables the rule in one additional workspace. Review the rule's `workspace_ids` list as well: it defines where the restricted rule is enabled and may contain workspaces besides the one you named. The restriction itself, in the Anthropic Terraform provider, is a single apply that sets the rule's `workspace_id` and turns `applies_to_all_workspaces` to `false`.